**"Methods paragraph": an example Claude skill**

"Methods paragraph" is a well-scoped skill offered as an example in Claude Academy's AI Fluency for Scientists (beta) course. A skill is a set of written instructions that Claude opens when a job matches, and this one says:

```
Turn these bench notes into the methods paragraph for this one assay. Use only what is written, and list what is missing.
```

Since the draft uses only what is written, you can check it against your notes.